The Anthropic SDK for Ruby is a library that gives Ruby applications access to the Claude API. An application loads the SDK, creates a client with `Anthropic::Client.new`, and sends messages to Claude by calling `messages.create` on that client. The SDK is distributed as the `anthropic` gem and needs Ruby 3.2.0 or later. Its full documentation is at platform.claude.com/docs/en/api/sdks/ruby.